**Claude on AWS: An Overview of the Three Routes**

Anthropic makes Claude available in Amazon Web Services (AWS) environments, and its "Claude on AWS" page frames the purpose in one sentence: "Give your team a thinking partner, build agents, and ship AI products to customers in your AWS environment." According to Anthropic, the arrangement pairs its safety-focused frontier models with the customer's own AWS account, billing, and procurement controls, and it runs on AWS scale and uptime built for enterprise workloads.

Three routes are offered. Two of them are labeled as Claude API options, meaning that developers call Claude from software, and the third is labeled as a Claude Apps option for employees.

The first API route is Claude Platform on AWS. It gives access to the full Claude Platform with AWS-native authentication and billing, along with what Anthropic calls dual commitment retirement. Anthropic describes it as the native Claude experience, with the full suite of Claude models and capabilities available on AWS.

The second API route is Claude on Amazon Bedrock. Here the Claude models are fully managed by AWS, and customers build with unified governance and international data locality.

The third route, Claude Enterprise in AWS Marketplace, serves employees rather than developers calling an API. It consists of secure products for staff, billed through AWS Marketplace. Anthropic calls it "a feature-rich way to put Claude in every employee's hands, billed through AWS."